Guessing how many tokens are left is a weak basis for managing lengthy work. Two models on the Claude API avoid the guess by tracking how much context window remains as the conversation proceeds: Claude Haiku 4.5 and Claude Sonnet 4.5, the second of which is retired on Anthropic-operated platforms. They plan long-running tasks around that remaining space. The capability is named context awareness, and no other Claude model has it.